Key unavailability and bucket unavailability are separate failure cases in Enterprise Frontier Safeguards (EFS), which is in beta on Claude Models on Google Cloud (Google managed). They differ in two respects for a platform's end customers. On timing, a key problem can lead to refused requests within about an hour, whereas a bucket problem has a grace period of up to 24 hours. On scope, key refusals can reach any Claude model and last until the key works again, while bucket refusals apply only to the models that EFS covers.